**Architecture decision record: Claude Fable 5.2 tutoring service on Amazon Bedrock**

*Context.* Our tutoring service holds long sessions with a large, repeated system prompt. We want to run it on Claude Fable 5.2 through Amazon Bedrock, and a later move to Claude Mythos 5.2 is possible. Bedrock offers both models through one endpoint only, `bedrock-runtime`. Bedrock's general feature list therefore does not decide what we get. The page for the `bedrock-runtime` endpoint lists what it lacks, and automatic caching is the exception, because it follows Anthropic's platform availability table.

*Decision 1: explicit cache breakpoints.* Automatic prompt caching is GA on Bedrock as a platform. On `bedrock-runtime`, however, sending `cache_control` at the top level of a request produces a 400. Our requests will use explicit breakpoints, and that choice holds for either model.

*Decision 2: no dependency on the compaction variants.* Compaction is in beta on Bedrock overall. Anthropic's docs, though, name neither Claude Fable 5.2 nor Claude Mythos 5.2 on Bedrock for these four items:

- on-demand compaction
- background compaction
- keep-tail compaction
- the tool runner compaction helper

The service will manage long sessions without them.

*Decision 3: no fallback credit in the plan.* The same gap applies to fallback credit, which the docs list for neither model on Bedrock. Our cost and failure-handling plans assume that it is absent.

*Consequences.* We write and maintain more session-handling code ourselves. In return, nothing in the service rests on behavior that is undocumented for these two models on Bedrock.